A prompt cache read on the Claude API is billed as a fraction of base input price, and the fraction depends on the model:

| Models | Cache read price |
|---|---|
| Claude Fable 5.2, Claude Fable 5.1, Claude Mythos 5.2, Claude Mythos 5.1 | 0.025× |
| Claude Opus 5.6, Claude Opus 5.5, Claude Sonnet 5.6, Claude Sonnet 5.5 | 0.05× |
| Other models | 0.1× |

A cache read occurs when a request's prefix is served from a stored entry.